**`sandbox_egress_restricted`, `authorization_check_unavailable` and `change_outcome_unknown`**

`sandbox_egress_restricted` is the only endpoint-specific HTTP 403 error code of the Claude API's beta Update Workspace endpoint (`POST /v1/organizations/workspaces/{workspace_id}`). `authorization_check_unavailable` and `change_outcome_unknown` are its two codes with HTTP status 503. All three appear as the value of `error.details.error_code` in the response body, and the general HTTP errors of the Claude API remain possible alongside them.